ZDR, short for zero data retention, is one of the properties recorded for PDF support on Claude Platform, and its eligibility value for this feature is "eligible." A caveat accompanies that value: restrictions apply to Covered Models. The eligibility of PDF processing therefore has to be read together with whether the model in use is a Covered Model.